**Do I have to download all our connectors and filter them myself, or can the Claude Connectors API narrow things down, say to enabled custom ones added this quarter?**

The server can filter for you. List Connectors (`GET /v1/organizations/connectors`, beta, Claude Enterprise only) has these optional query parameters:

- `created_at[gt]`, `created_at[gte]`, `created_at[lt]`, `created_at[lte]`: RFC 3339 timestamp bounds, which you can combine into a range;
- `directory_connector_ids[]`: up to 100 directory listing IDs, each prefixed `mcpd_`;
- `enabled`: a boolean matching the on/off switch;
- `installation_source`: `directory` or `custom`.

```bash
curl -G https://api.anthropic.com/v1/organizations/connectors \
    --data-urlencode 'enabled=true' \
    --data-urlencode 'installation_source=custom' \
    --data-urlencode 'created_at[gte]=2026-10-01T00:00:00Z' \
    --data-urlencode 'created_at[lt]=2027-01-01T00:00:00Z' \
    -H 'anthropic-version: 2026-10-21' \
    -H 'anthropic-beta: ce-connectors-2026-09-16' \
    -H "Authorization: Bearer $ANTHROPIC_API_KEY"
```